`enforceAvailableModels: true`, set in the same `cli` block as a Claude apps gateway policy's `availableModels` list, fixes sessions that start on a model the policy excludes. When the list contains an alias such as `sonnet` or a built-in ID such as `claude-sonnet-4-6`, Claude Code sessions begin on one of those models, and the Default option in `/model` resolves to it. Without the setting, a list that omits Claude Code's default model can cause `400` errors until the developer picks a listed model.

```yaml
- match: {}
  cli:
    availableModels: [sonnet]
    enforceAvailableModels: true
```